All outbound traffic from a ski resort's concierge app passes through a company gateway that forwards only listed headers. Before trying `claude-opus-5-6` with the app's OpenAI Python SDK code, the developer drafts a gateway rule to move the key into some other header, supposing that Anthropic will not read the one OpenAI uses.

No rewrite is needed. The Claude API's OpenAI SDK compatibility layer fully supports the `authorization` header. What changes is the credential, which becomes a Developer API key from the Claude Console, along with the base URL and the model name:

```python
import os
from openai import OpenAI

client = OpenAI(
    api_key=os.environ.get("ANTHROPIC_API_KEY"),
    base_url="https://api.anthropic.com/v1/",
)
```

One more header matters for some keys: a personal or service account key scoped to the organization also requires `anthropic-workspace-id` on every request, so the gateway must forward it too. The layer is primarily meant for testing and comparing models.